**Q: I'm new to this. I asked Claude to look through my Gmail for RSVPs for our conference and nothing happened with my inbox. What did I miss?**

Most likely the Gmail connection isn't active yet. There are two steps. First, go to the connectors directory, where Claude's integrations with outside tools are listed, and enable the Gmail integration. Second, check the chat bar of your conversation and make sure Gmail is toggled on there. Enabling it in the directory is only half of the setup, so confirm the toggle as well. Once both are done, Claude can search your recent emails, extract the details related to your upcoming event, and organize the logistics you're tracking.